The `command.run` hook of Claude Code's diff mod handles three commands. For `diff`, it pins the repository when none is pinned and the pane is closed, opens or closes the pane of uncommitted changes, says which, and remembers the choice. A run that starts before the last one has finished does nothing. For `clear` and `resume`, it forgets the session's state, including the pinned repository. `/resume` closes the pane, whereas `/clear` leaves an open pane up and reads the repository it shows afresh.